# On-call runbook: outcomes of the fallback credit retry loop (Python)

Use this runbook when a service that retries Claude refusals on another model raises an alert. The service uses fallback credit, a beta feature (`fallback-credit-2026-07-01`) in which a refusal's token gets the retry billed at cache read prices, which differ by model. `attempts` is a list of message and token pairs, and `send` wraps `client.beta.messages.create`.

```python
for index, (retry_messages, retry_token) in enumerate(attempts, start=1):
    try:
        response = send("claude-opus-4-8", retry_messages, retry_token)
        break
    except anthropic.BadRequestError:
        if index == len(attempts):
            raise
```

**Alert: `anthropic.BadRequestError` escaped the loop.** The final attempt in the list got a 400 error. Earlier 400s were swallowed without notice, since each one only moves the loop to the next, simpler retry. Look at the refused response's content. If it has a `server_tool_use` or `mcp_tool_use` block, the escape is intended: the tokenless retry was never queued, because it would run those server tools a second time. Do not resend without the token by reflex. Show the cost, or get the user's approval first.

**Alert: 529 errors saying redemption is temporarily unavailable.** This error is not a rejection of the token. The token is kept and the SDK retries the call. The loop catches only `anthropic.BadRequestError`, so a 529 never pushes it down to a simpler retry. Leave the `except` clause as narrow as it is.

**Alert: a user received a refusal, with no exception and no retry logged.** Check two things on the refused response. When `stop_details` has no `fallback_credit_token` and the content includes a server tool block, `attempts` is empty. No token means no token-bearing retries, and the tool block rules out the tokenless one. The loop body never executes, and the refusal stays as the result.